A backend developer is weighing whether a large project she maintains could be moved to another programming language, and she wants to hear from someone who has done it with an AI coding tool. One session at Code w/ Claude 2026 Tokyo covered that kind of project. It featured Jarred Sumner, the creator of Bun, walking through the rewrite of Bun to Rust.

The session dealt with two questions: why his team rewrote Bun to Rust, and how they did it. The method named for the rewrite was dynamic workflows in Claude Code. Keynotes, demos and conversations recorded at Code w/ Claude 2026 Tokyo are offered for replay on claude.com, so the developer can begin her search there, looking for the Tokyo session on rewriting Bun in Rust.